A consulting firm wants to see how much meeting time one partner, Anselm, ran on Zoom during a given stretch of weeks. The Zoom plugin's minutes-calculation guide covers single-user reporting with `getUserMeetingReport(userId, from, to)`, built on the Zoom Reports API.

```javascript
const response = await axios.get(
  `https://api.zoom.us/v2/report/users/${userId}/meetings`,
  {
    params: { from, to, page_size: 300 },
    headers: { 'Authorization': `Bearer ${accessToken}` }
  }
);

const totalMinutes = response.data.meetings.reduce(
  (sum, m) => sum + m.duration, 0
);
```

The `from` and `to` values bound the period, and `page_size` is set to 300. Adding every meeting's `duration` yields `totalHostMinutes`; host minutes are the Meeting SDK billing unit, based on meeting length rather than attendee count. The length of the `meetings` list becomes `totalMeetings`, and the list itself is returned too.